A news publisher's engineer is told only to "use Claude on Google Cloud." Her plan has a headline generator built on the Messages API and a fact-gathering agent built on Managed Agents, and she wants step-by-step timing for both in the newsroom's monitoring tool.

OpenTelemetry tracing provides that view. It is a vendor-neutral standard that records a request as a trace and each step as a span. The instruction she received is ambiguous, because the two Google Cloud offerings differ in what they trace:

| Platform | APIs listed for tracing |
| --- | --- |
| Claude Models on Google Cloud (Anthropic managed) | Messages API, Managed Agents |
| Claude Models on Google Cloud (Google managed) | Messages API |

The headline generator can be traced on either offering, on all models. Only the Anthropic managed offering lists tracing for the fact-gathering agent's sessions, so it fits her full plan.